**Which call measures a prompt on Amazon Bedrock (bedrock-runtime)**

Farm field reports vary from a few lines to many pages, and a crop-advice app that sends them to Claude Opus 4.5 through Amazon Bedrock (bedrock-runtime) currently cuts every report at a fixed word count. Its developer would rather cut based on the size the model will actually see.

Token counting does this job: it determines how many tokens a message contains before the message goes to Claude. The route depends on the platform. On the Claude API the endpoint is `/v1/messages/count_tokens`. On Amazon Bedrock (bedrock-runtime), counting is done through Amazon Bedrock's own `CountTokens` API, so that is the call the app makes before each Messages API request.

Claude Opus 4.5 is supported there, along with Claude Opus 4.6, Claude Sonnet 4.6 and Claude Haiku 4.5, and no other models. Since a token count is an estimate that might be off by a small amount, the cutoff should leave some margin.